**Q: If I take a server off the SSH allowlist in Claude Desktop, do people who are already working on it get kicked off, or does it only block new logins?**

It does both on Claude Desktop 19.28495.1 or later. `sshHostAllowlist` is the list of hosts that SSH remote sessions may use. Once a device applies a list that no longer allows a host, the app refuses new sessions and connections there. Within minutes it also ends the sessions and terminals running on that host and discards unsent messages. Allowing the host again won't restore them, and `[]` ends them on every host. Nothing is ended where the app can't be sure of the list, such as a locally applied one. Earlier releases don't stop a session that is already running.